Karim has turned on the Agent Platform API in his company's Google Cloud project and has been told to switch on the Claude models next. He isn't sure where that happens or whether his account is the right one to do it.

On Claude on Google Cloud (Google managed), models are enabled in Model Garden, the part of the Google Cloud console where each model has its own card. He opens the card for every Claude model the team will use and clicks Enable.

Whoever clicks Enable must hold a specific role in Identity and Access Management (IAM), called Consumer Procurement Entitlement Manager:

```
roles/consumerprocurement.entitlementManager
```

If Karim lacks that role, he needs to get it or leave the step to someone who has it. Enabling models is part of getting the project ready, which is done once per project, usually by an admin.